A law firm that wants its own playbooks and approval workflows inside a Claude plugin can fork one that Anthropic built, since those plugins are open source; installing one unchanged is also an option. Specialized data and skills built by providers reach Claude through partner plugins. Both kinds are described in Anthropic's legal industry guide, which defines a plugin as a single installable package of skills, subagents and connectors for a practice area.